A session that wrote an incident diagnosis believed it at the time, which is why Anthropic's On-Call Kit keeps that session out of the grading. The job goes to a different session or a subagent, given just the detection-time input, the posted diagnosis and the real outcome, along with a skeptical prompt: "find the reason this grade should be lower". Final grades still need a human's confirmation. The kit's replay protocol in `eval/replay.md` calls this step grading in a fresh context.